A novelist on a MacBook saves chapters to her desktop and research to her downloads folder. She wants Claude to work in those two places and has an empty configuration file open with no idea what to type.

The Filesystem Server, a local Model Context Protocol (MCP) server that needs Node.js 24 or later, gives Claude Desktop file tools for the directories she names. On macOS, `claude_desktop_config.json` should contain:

```json
{
  "mcpServers": {
    "filesystem": {
      "command": "npx",
      "args": [
        "-y",
        "@modelcontextprotocol/server-filesystem@2.4.1",
        "/Users/username/Desktop",
        "/Users/username/Downloads"
      ]
    }
  }
}
```

She replaces `username` with her actual computer username in both paths, saves, and completely quits and restarts Claude Desktop. The server runs with her account's permissions, so she should list only folders that she is comfortable having Claude read and modify.